**Keeping follow-up turns on the model that accepted**

After Claude Fable 5 refuses a turn and Opus 4.8 answers it, later turns of the conversation should stay with Opus 4.8. With `BetaRefusalFallbackMiddleware` installed on a client in the Anthropic Python SDK, that pinning comes from carrying one state object from turn to turn. The object is a `BetaFallbackState`: instantiate it a single time, outside the per-turn code, and enter it around each `client.beta.messages` call.

```python
from anthropic import Anthropic, BetaFallbackState, BetaRefusalFallbackMiddleware

client = Anthropic(middleware=[BetaRefusalFallbackMiddleware([{"model": "claude-opus-4-8"}])])
state = BetaFallbackState()

def turn(messages):
    with state:
        return client.beta.messages.create(
            model="claude-fable-5", max_tokens=1024, messages=messages
        )
```